# Three Company Types Compared: Special Considerations in Task 2 of initiating-coverage

Task 2 (Financial Modeling) of the initiating-coverage skill, part of the equity-research plugin in Anthropic's anthropics/financial-services repository, names three common model types and lists special considerations for each.

| | High-growth tech/SaaS | E-commerce/retail | Manufacturing/industrial |
|---|---|---|---|
| Revenue and capacity | ARR growth and net retention; modeled by product line and geography | Revenue by product category and channel; store count and comp store growth, if applicable | Production capacity utilization |
| Costs and margin | Heavy R&D and S&M spend | Fulfillment costs | Raw material costs and pricing; gross margin bridge (volume/price/mix/cost) |
| Capital | None listed | Inventory turns and working capital | CapEx-heavy models; working capital cycles |
| Customers and profitability | Unit economics (LTV/CAC); path-to-profitability timeline | Customer acquisition | None listed |

ARR is annual recurring revenue, R&D is research and development, S&M is sales and marketing, and LTV/CAC compares a customer's lifetime value with customer acquisition cost. CapEx means capital expenditure, and comp store growth is growth at comparable stores.

Working capital appears for both retailers and manufacturers, paired with inventory turns in the first case and described as cycles in the second. Customers come up for SaaS companies through unit economics and for retailers through acquisition. The store metrics are the only items marked conditional.

Separately from these lists, the skill's completeness standard sets size targets for the model: 40-50 line items in the Income Statement, and a Revenue Model with 20-30 rows for the product breakdown and 15-20 rows for the geography breakdown.